**Which browser is Claude's default**

Claude in Chrome, the extension that lets Claude work in your own Chrome browser, stays your default if you already use it. For anyone else, the default is the built-in browser, which comes with Claude Desktop and opens beside the conversation. The default can be changed at any time through the **Preferred browser** setting.